**Organization settings > Billing: cancelling a self-serve Claude Enterprise plan**

Organization settings > Billing is the page from which a self-serve Claude Enterprise plan is cancelled. An Owner or Primary Owner can do this. The cancellation is not immediate: it takes effect when the current annual billing cycle ends, and the organization continues to have access up to that point. Sales-assisted Enterprise plans follow another route, through the Anthropic Contact or the Sales team.